# SSH remote sessions from an offline install of Claude Desktop on 3P

Claude Desktop on third-party (3P) has an offline installer for networks that can't reach `downloads.claude.ai`. It builds in the components that a standard install fetches from that address, and it also covers SSH remote sessions, where the app on a user's device connects to a separate machine, the host, over SSH.

Such a session depends on two programs that Claude Desktop places on the host. One is the remote server, and the other is the Claude Code engine. When Claude Desktop comes from the offline installer, the installed package carries its own copies of both programs for Linux hosts. As a result, a Linux host can be set up while `downloads.claude.ai` is unreachable from the device and from the host alike.

No configuration is needed to get this behavior. Claude Desktop uses the bundled copies on its own, and there is no setting for an administrator or user to turn on first.

The bundled builds cover these Linux variants:

| CPU architecture | C library |
| - | - |
| x64 | glibc or musl |
| arm64 | glibc or musl |

The benefit is limited to Linux hosts. The offline package includes neither program for hosts that run macOS or Windows, so the independence from `downloads.claude.ai` doesn't extend to them. The limit concerns the operating system of the host, the machine at the far end of the SSH connection.